Claude for Government organizes administration to match how departments are organized. Department-level administrators allocate prepaid usage to sub-agencies, while each sub-agency manages its own users. Layered configuration sets defaults for the sub-agencies, and those defaults include what Claude can connect to and which features of the Anthropic platform are available.